A new sales manager at a payroll vendor has inherited forty accounts and no method for judging them. He was about to write his own checklist for spotting shaky customers, plus templates for cold emails and call preparation.

The Sales plugin for Claude Cowork already covers that ground. It helps with prospecting, crafting outreach, building deal strategy, prepping for calls, managing a pipeline, and writing personalized messaging. It ships with `/pipeline-review` and other account-health skills that are already structured to score a book of business, meaning his set of accounts, and to flag what is at risk.

He adds the Sales plugin in Cowork and uses those skills as a starting point, which he can later customize with his own practices. Where an admin manages plugins, the Sales plugin may not be available to him yet.